`OfBetaManagedAgentsAgent` is the variant of `anthropic.BetaSessionNewParamsAgentUnion` that pins a Claude Managed Agents session to a specific agent version in the Anthropic Go SDK. It points to `anthropic.BetaManagedAgentsAgentParams`, which carries the agent's `ID` and a `Version` wrapped in `anthropic.Int`. Go SDK 2.16.0 and earlier name the field `OfBetaManagedAgentsAgents`.

```go
session, err := client.Beta.Sessions.New(ctx, anthropic.BetaSessionNewParams{
    Agent: anthropic.BetaSessionNewParamsAgentUnion{
        OfBetaManagedAgentsAgent: &anthropic.BetaManagedAgentsAgentParams{
            ID:      agent.ID,
            Version: anthropic.Int(agent.Version),
        },
    },
    EnvironmentID: environment.ID,
})
```